Some cases in the StockPilot workshop need a person to review them, and the agent has a four-line message for those. The reviewer sees which SKU is involved, the quantity being recommended together with a confidence value, the flags as comma-separated values, and the reason for the review.

```
:octagonal_sign: *Review needed* — {{sku}}
Recommended qty: {{qty}} (confidence {{confidence}})
Flags: {{flags_csv}}
Reason: {{reason}}
```

Within the notify-templates skill in anthropics/cwc-workshops, this format appears under the heading "Escalation (human review needed)".